JavaScript's built-in `Error` can be thrown from the `run` function of a tool in the Anthropic TypeScript SDK, where `run` is the function that carries out the tool call. The error's message is then converted to a text content block. The SDK's dedicated class for reporting tool failures to the model is `ToolError`, from `@anthropic-ai/sdk/resources/beta/messages`, which takes a string or text blocks.

```typescript
import { betaZodTool } from "@anthropic-ai/sdk/helpers/beta/zod";
import { z } from "zod";

const stockTool = betaZodTool({
  name: "check_stock",
  inputSchema: z.object({ sku: z.string() }),
  description: "Check stock for a product",
  run: (input) => {
    throw new Error(`Unknown SKU: ${input.sku}`); // message becomes a text block
  }
});
```